Tokens from requests sent with `server-side-fallback-2026-07-01` permit a Claude API fallback credit retry (beta) to omit `thinking`, `output_config.effort` or `output_config.task_budget` when the fallback model rejects the value. The field must be removed, not replaced with another value. Any other token offers no such route: a rejected setting other than effort or speed leaves no valid retry, and the request should be retried without the token. Amazon Bedrock and Claude Models on Google Cloud (Google managed) return a 400 error for this beta.